During a code review, an engineer suggests that every Model Context Protocol (MCP) schema should simply state its own version, with no assumed one. A colleague recalls that SEP-1613, created on 2025-10-06, already weighed this idea before making JSON Schema 2020-12 the default.

Having no default was rejected as needlessly verbose boilerplate. Draft-07 as the default was turned down after community feedback because it is older and less capable. Treating several versions as equal was refused because it creates unpredictability and fragmentation. The SEP still lets a schema declare its dialect, or version, through the `$schema` field. It gave three reasons: existing schemas get a migration path, implementers gain flexibility without protocol changes, and the approach follows JSON Schema best practices. The team keeps `$schema` for non-default cases and consults the current MCP specification, since the SEP is historical.